# How to Set Up Claude Tag for On-Call Triage

These steps prepare Claude Tag to investigate paging alerts in a team's on-call channel.

1. **Add Claude Tag to the on-call channel.** This is the channel where your alert integration posts paging alerts.

2. **Connect three tools.** Claude Tag needs monitoring, paging and the code host.

3. **Decide what Claude may change.** What Claude can do in a channel's tool connection is set by the access and permissions that your admin grants there. For on-call work, this choice determines whether Claude runs the rollback step itself or writes it out for a person to run.

4. **Let alerts reach Claude without a person.** Turn on proactive replies (the Respond automatically setting) and have the alert integration include @Claude in each alert.

5. **Write the standing responsibility.** A standing responsibility is a job that you give Claude once and that it keeps for the channel. Your message should name who to mention when something breaks and state that Claude waits for a person's approval before a rollback. Link the runbook and the owner list if they are not already in the channel.

6. **Send it once, as a new message in the on-call channel.** Claude saves the instruction for that channel and investigates each paging alert that tags it from then on.

A message for step 5 might read:

```
@Claude This is a standing responsibility for this channel. Investigate each
paging alert that tags you, following our runbook, and post what broke, why
and a proposed fix in the alert's thread. Mention whoever is on call. Wait
for a person's approval before any rollback.
Runbook: <link>
Owner list: <link>
```

You do not need to repeat this message for later alerts.